The Intuit Developer plugin in the Claude marketplace lists four sandbox tools among its 12 tools. Each one starts with `Intuit_developer_sandbox_` and ends with an action word:

```
Intuit_developer_sandbox_create
Intuit_developer_sandbox_delete
Intuit_developer_sandbox_list
Intuit_developer_sandbox_reset
```

Sandbox setup is also named in the plugin's description as one of the steps it guides users through when onboarding for a first QuickBooks API call.